Chaining `with_options()` in front of `messages.create(...)` is how the Anthropic Python SDK applies per-request overrides. Settings such as `timeout` and `max_retries` passed this way hold for that single Claude API call. The client object is not mutated, so later calls on it keep the original configuration.

```python
client.with_options(timeout=5.0, max_retries=5).messages.create(
    model="claude-opus-5-6",
    max_tokens=1024,
    messages=[{"role": "user", "content": "Hello"}],
)
```